Leaving a field blank can switch a capability on in Claude Managed Agents (beta). An agent created as `multiagent_20261001`, or moved to that type, ends up with dynamic workflows enabled if the request omits the setting or gives it as null. Sending null in a later update has the same effect:

```
workflows: null
```

A null here means enabled, never off. Relying on that default is discouraged, so the agent's configuration should spell out its `workflows` value explicitly.